**Q: `parallel()` in the Claude Cookbook workflows notebook: what goes in, what comes out?**

One prompt string and a list of input strings go in, and a list of result strings comes out. In the Python notebook "Basic workflows" (December 19, 2024), the function is defined like this, with `llm_call` as the notebook's helper for making an LLM call:

```python
from concurrent.futures import ThreadPoolExecutor

from util import extract_xml, llm_call

def parallel(prompt: str, inputs: list[str], n_workers: int = 3) -> list[str]:
    """Process multiple inputs concurrently with the same prompt."""
    with ThreadPoolExecutor(max_workers=n_workers) as executor:
        futures = [executor.submit(llm_call, f"{prompt}\nInput: {x}") for x in inputs]
        return [f.result() for f in futures]
```

The stakeholder example passes a shared analysis prompt first and a list named `stakeholders` second, then stores the returned list in `impact_results`. It is sample code for demonstrating the concept, not production code.